A florist's ordering site has its homepage at `https://www.example.com`. While preparing Claude account login for launch, the developer must show control of the app's domain and wonders whether that means `www.example.com` or the shorter name.

Sign in with Claude (beta) defines a domain as a hostname without a leading `www.`, and an OAuth app's domain is the domain of its homepage. A homepage at `https://www.example.com` therefore has the domain `example.com`.

The homepage is set in the **Prove your domain** step of the checklist on the app's page in the Claude Console, or on the **Appearance** tab. It must be on a domain of your own, since a hosting service's shared domain doesn't qualify. Domain and hostname are different things: adding or removing `www.` on a live app's homepage changes the hostname, which limits sign-in to test users until Anthropic approves it.